**Q: My agent's message thread is getting really long. I'd love to swap the old turns for a short recap and keep using the same thread. How do I do that?**

The same thread can't do it. A message thread (the Messages API beta `message-threads-2026-08-12`, which stores a conversation server-side) is append-only, so its earlier turns can't be replaced with a summary.

Compact by starting over from the recap. Write the summary in your own code, then send it as an ordinary message in a new create request, along with `system` and `tools`. The message and thread fields look like this:

```json
"messages": [{"role": "user", "content": "<your summary>"}],
"thread": {"type": "create"}
```

Continue from the new response's `id` afterward. Don't set the `compaction` parameter for this, because a request with `thread` that sets it returns a 400.